**What a Claude Tag session runs in**

Every Claude Tag session, the unit of work behind one conversation, runs in a sandboxed compute configuration that carries a network access setting. A configuration scoped to an individual account cannot be set for a channel, because channels require organization scope. Claude Tag's name for this sandboxed compute configuration is the environment.